Every department head at a furniture manufacturer has sent the strategy director a wish list for AI, and together the lists cover nearly all of the company's work. He has to decide how much to take on at once. Anthropic's Enterprise AI Transformation Guide advises him to start narrow. It says successful AI transformation begins with a few clear pilot projects aligned to business objectives, and it warns against attempting to transform everything simultaneously. The guide notes that each business function presents its own opportunities, which depend on two things: the company's current pain points and its potential for sustained improvement. In practice, the director would go through the lists, identify where AI can deliver meaningful improvement and the greatest impact, justify the investment required, and choose a handful of those as pilots.